Test users' connections to a Linked billing app (Claude Platform OAuth, beta) survive Anthropic's review whatever the result. Test users are the people you name who may link their organizations before the app is live. Their connections stay while the status is **In review**, stay after **Not approved**, and stay after approval. What differs is your control of the list: you can add and remove test users during the review and after a **Not approved** result, but the Claude Console hides the **Test users** list when the app is approved.